**Which spend error should support forward to the customer?**

*Writing a runbook for our support team. We see two spend-related codes from the Claude API's linked billing beta, and agents keep emailing customers about both.*

Forward only the 402. `linked_organization_spend_limit_reached` (402) comes from the customer's side: their spend cap for your app, their organization's monthly spend limit or their credit balance. The response doesn't say which, so ask someone with the Admin or Billing role there to check all three in the Claude Console.

Keep `enforced_spend_limit_reached` (429) internal. The customer's cap for your app isn't its cause, so they can't fix it. Your organization reached its usage tier's monthly spend cap and must request a higher one or wait for the next month (UTC).